**Briefing: access, support and continuity for Westlaw Deep Research in CoCounsel Legal**

*Provider and requirement.* Thomson Reuters is the provider of the Westlaw Deep Research skill, named `cocounsel-legal:deep-research`, in the CoCounsel Legal plugin for Claude. Using it takes a CoCounsel Legal subscription with the MCP connector enabled for the user's account.

*Support contact.* Questions about entitlement or access go to cocounselsupport@tr.com. The skill tells Claude to share this address in two situations: when the system fails, and when the user has questions about access. In those cases Claude also shares the subscription requirement and three Thomson Reuters policy links:

- Privacy: https://www.thomsonreuters.com/en/privacy-statement.html
- Terms: https://www.thomsonreuters.com/en/terms-of-use.html
- Accessibility: https://www.thomsonreuters.com/en/policies/accessibility.html

*How a run ends.* Each research session has an identifier, the `conversation_id`, which Claude uses to check status. A check that shows `is_terminal` as true and the status as 'complete' sends Claude to fetch the report with that identifier. A status of 'failed' ends the run. Claude then explains the `error_type` and `failure_reason` to the user in ordinary words, without exposing the names of those fields.

*Continuing a topic.* A follow-up question on the same topic does not call for a fresh research session. The skill directs Claude to use `follow_up_deep_research` with the same `conversation_id` as the original research.